Sorting students after a social studies lesson calls for criteria written for that lesson's standard, because bare labels are not accepted. As an example, a student who makes a claim and cites two sources with sourcing reasoning lands in "Got it". One whose sourcing reasoning is absent or generic lands in "Almost there". One who cannot state a claim independently, or who cites without attribution, lands in "Needs re-teaching". Such explicit sort criteria are required for the exit ticket under Formative Check in the teacher plan of Anthropic's `k12-lesson-differentiation` skill.